The example prompt in Claude Academy's use case "Create a volunteer management system" has two opening parts. It first introduces the organization and its problem: a nonprofit offering tutoring and reading programs to elementary students, with 45 volunteers, outdated role descriptions, inconsistent onboarding and volunteer tracking spread over scattered spreadsheets. It then itemizes what Claude should deliver under four headings: role descriptions, an onboarding system, communication templates and a tracking system.